**I've wired up OAuth plenty of times, but I want to double-check Zoom's URLs. For a Team Chat app acting as the user, do authorization and token exchange go to two separate zoom.us addresses?**

They do. For a user-type integration, which uses the Team Chat API and posts messages as the user, the Team Chat get-started guide in the Zoom plugin (in Anthropic's knowledge-work-plugins repository) gives these OAuth endpoints:

- authorize: `https://zoom.us/oauth/authorize`
- token exchange: `https://zoom.us/oauth/token`

The guide lists using these endpoints correctly as one of the steps for the user type, alongside implementing the OAuth code flow and calling `POST /v2/chat/users/me/messages` with a bearer token. The token URL is also the one that bot-type (Chatbot API) integrations use for their `client_credentials` token requests.